A ticketing startup for live music connected Claude to its internal venue database months ago using a setup token. The team has since adopted a central certificate system and wants the signing key kept there. A developer searches the running deployment for a setting to flip.

For MCP tunnels in Claude Enterprise, changing the certificate option on a running install works by replacement: a second install replaces the first. The options are setup token, your own certificate authority (CA), and your own server certificate.

This team's target is your own server certificate, the option that keeps the CA key out of the deployment. The developer plans a second install of the tunnel stack, the deployed tunnel software, with that option. It involves a CA that the team creates, an Owner or Primary Owner adding it in claude.ai, and a server certificate that the team issues and renews.